`status` on a Compliance API remote session (Claude Enterprise only) takes one of five values: `pending`, `active`, `paused`, `archived` or `failed`. The value `pending` means the session is still being provisioned and has no transcript yet. Until provisioning completes, `GET /v1/compliance/apps/sessions/remote/{session_id}/messages` returns 404 for that session. None of the five values represents deletion, and deleted sessions are never returned.